**Q: We run an MCP server, and some of our users have older clients that still call `initialize`. Do we have to cut them off to go stateless?**

You don't have to. SEP-2575, "Make MCP Stateless" (a Model Context Protocol proposal created 2025-06-18, status Final), removes the `initialize` handshake from the new protocol version, but a server that wishes to support both old and new clients MAY do so. Such a server keeps implementing the old `initialize` RPC to handle legacy clients, and also exposes the new stateless RPCs, such as `server/discover`, for updated clients. The requirement level is MAY, so dual support is your choice, and a legacy client cannot count on every server offering it.